An engineering lead has just finished a practice audit of a sample customer-service system and wants to know whether her conclusions were right. She worked through the support-desk example in the GitHub repository anthropics/single-agent-loop-kit: a made-up company, Tamberwick Home, whose system starts as a router plus six subagents, each with its own prompt, tools and context.

The file she needs is `examples/support-desk/ANSWER-KEY.md`. The example was built with a known right answer for each subagent, and the key lists that planted verdict together with the evidence planted for it. It opens with an instruction about timing: "Read this after you have run the audit, not before." Its purpose is to let her check that the audit lands where it should, so she compares her finished verdicts against the table now that her own are written down.